# Decision guide: which search does a RAG query need?

A retrieval-augmented generation (RAG) pipeline can look up content by meaning, by exact wording, or by both. The guidance below follows Anthropic's Claude with Google Cloud's Vertex AI course.

**Does the match depend on meaning?** That is the job of semantic search. It is built on embeddings and vector databases, and its strength is contextual understanding.

**Does the match depend on a precise term?** That is the job of lexical search, which is classic text search for exact term matching. An incident ID such as "INC-2023-Q4-011" is a typical case: the user wants the sections where that exact string appears. The technique to use for the lexical side is BM25 (Best Match 25).

**Does a pipeline that already has semantic search need precise term matching as well?** Then combine the two rather than swapping one out. The solution is to pair semantic search with BM25 lexical search, an arrangement called hybrid search.

| Need | Approach | Basis |
|---|---|---|
| Match by meaning | Semantic search | Embeddings and vector databases |
| Match an exact term such as an ID | Lexical search with BM25 | Classic text search |
| Both | Hybrid search | Both searches, with results merged |

Choosing hybrid search gives the pipeline the contextual understanding that semantic search offers together with the precision that BM25 brings to exact terms.